**Sign-in settings of a new Enterprise Admin Console organization**

The Enterprise Admin Console, where Anthropic hosts an organization's Claude Desktop 3P configuration, comes with a new Claude Enterprise organization and a Primary Owner whom you name when you request it. When no existing organization has verified that Primary Owner's email domain, the new organization begins with sign-in settings of its own. Two organizations with separate sign-in settings can't both verify one domain. Naming the same Primary Owner for them is the way to share single sign-on and verified domains.